**Why two different `...Union` types just to say one sentence to the agent?**

*Chatty question, sorry. I'm writing a helper in Go that turns a string into a Claude Managed Agents user message, and I keep mixing up which union wraps what.*

They answer different questions. The outer union, `BetaManagedAgentsEventParamsUnion`, fills the `Events` slice and picks the kind of event, which is `OfUserMessage` here. The inner one, `BetaManagedAgentsUserMessageEventParamsContentUnion`, fills the message's `Content` slice and picks the kind of block, `OfText` here.

```go
func userMessage(text string) anthropic.BetaSessionEventSendParams {
    return anthropic.BetaSessionEventSendParams{
        Events: []anthropic.BetaManagedAgentsEventParamsUnion{{
            OfUserMessage: &anthropic.BetaManagedAgentsUserMessageEventParams{
                Content: []anthropic.BetaManagedAgentsUserMessageEventParamsContentUnion{{
                    OfText: &anthropic.BetaManagedAgentsTextBlockParam{Text: text},
                }},
            },
        }},
    }
}
```

Both `Of...` fields take pointers. Pass the value to the beta method as `client.Beta.Sessions.Events.Send(ctx, session.ID, userMessage("List the failing tests"))`, with your event stream already open.